A sales administrator cleaning up the pipeline finds a request whose customer went quiet weeks ago without answering the plant's questions. He assumes it now counts as turned down.

The intake form contract of the claude-for-manufacturing plugin says otherwise. Its `inquiry_state` field tracks where an inquiry is in its own life, and `stale` means it has been left waiting on the customer. When the `quote-build` skill meets a stale inquiry, it either quotes with exclusions naming the unanswered questions or does not quote. It must never read stale as declined. Whether a human has ruled on the job is a separate field, `bid_decision_state`, and only an estimator sets that to `declined`. Nothing in the contract lets a timeout become a decline.